Zanele wraps her plugin's test job in a timer and writes the installed Claude Code version into a notes file by hand. Her lead has now also asked roughly what each test run costs.

All three answers are in the JSON result of `claude plugin eval` (Claude Code v2.1.269 or later), available as `aggregate-result.json` or through `--json`:

- `costUsd` is the estimated cost at list price, including judge calls, the model calls made by graders that have a second model judge the reply.
- `durationSeconds` is the wall-clock time in seconds.
- `claudeVersion` is the Claude Code version that ran the suite.

```python
import json

r = json.load(open("results.json"))
print(r["costUsd"], r["durationSeconds"], r["claudeVersion"])
```

Zanele should report `costUsd` as a list-price estimate. The calls themselves count against her plan's usage limits or her API bill.